Interleaved thinking, in which Claude reasons between tool calls, has stable availability on the Claude API, Amazon Bedrock, Amazon Bedrock (bedrock-runtime), Claude Platform on AWS, Claude Models on Google Cloud (Anthropic managed), Claude Models on Google Cloud (Google managed), and Microsoft Foundry. On each of these platforms, Claude Opus 4.5 and Claude Haiku 4.5 interleave only with the deprecated extended thinking and the beta.